**The safe-refactor wrapper skill**

`.claude/skills/safe-refactor/SKILL.md` is Delba de Oliveira's example of a wrapper skill, from her July 22, 2026 article on Claude Code verification loops. A wrapper is a custom skill that invokes an original skill you can't modify and then invokes your own verification skill. The example wraps /simplify:

```
# .claude/skills/safe-refactor/SKILL.md
Run /simplify on the current diff first.
When /simplify finishes, invoke /verify-no-public-api-changes.
```